**Once we activate the new org on Google Cloud, does a clock start on our old Anthropic organization? We can't finish this quarter.**

You set the pace. Your existing Anthropic organization and the new one for Claude Models on Google Cloud (Anthropic managed) are independent of each other, and both can serve traffic in parallel. Workloads can move over gradually, a few at a time, across as many releases as suit your team.

During the overlap, the existing organization keeps its current billing, while usage on the new one is billed through Google Cloud Marketplace. One check belongs before any production shift: review the rate limits for Claude Models on Google Cloud (Anthropic managed).